# Owner's Briefing: What the Hours Flags in payroll-prep May Mean

**Subject.** The file `anomaly_rules.md` belongs to the payroll-prep skill of Anthropic's Small Business plugin, in the GitHub repository anthropics/knowledge-work-plugins. It lists every payroll check along with its firing condition and wording. Each check ends in a flag to the owner, and no check alters the data, so the decision stays with the owner.

**Zero hours for a regular worker.** The rules say this often indicates a missing timesheet and sometimes a quiet termination.

**More than 16 hours in one day.** A punch error, meaning a faulty clock-in or clock-out record, is almost always the cause, although such a day is occasionally real.

**Seven days worked in a row.** Fatigue is one concern. Premium pay, in some states, is the other.

**A single shift over 12 hours.** This flag can appear on the very first run, when nothing is on file. The rules describe the other hours checks as silent at that point for lack of a baseline, schedule or stated policy, and they consider twelve hours long enough to merit a sentence even when the shift proves real. The sample wording reads:

> Marcus shows a 19-hour shift Tuesday, 5:10 AM to 12:20 AM. This is your first run so I have nothing to compare it against — real long day, or a punch he forgot to close?

**A shift past midnight.** Marcus's shift ends after midnight yet is labeled Tuesday, the day it began. Under the skill's overtime rules, such hours belong to the start day unless the owner's policy differs. In daily-overtime states the owner's rule likewise prevails, and weekly overtime is applied and announced when no rule has been stated.